An analyst at an esports league compares VPN logs with Claude usage by eye, two browser tabs side by side. The team's developer wants both in one view in Microsoft Sentinel.

Each `Activity` object from Claude Platform's Compliance API Activity Feed carries fields that join against events in a SIEM (security information and event management system) such as Splunk, Datadog, Microsoft Sentinel or Cribl:

- `actor.ip_address` matches network, VPN and endpoint logs.
- `actor.user_id` matches the identity provider's stable user identifier.
- `actor.email_address` matches directory email when no stable ID is available.
- `actor.user_agent` matches endpoint and device inventory, and shows the client app that made the request.
- `created_at` supports time-window correlation across any source.

For the VPN comparison, `actor.ip_address` and `created_at` are the relevant pair. Some actor types lack these actor fields, so the join logic checks the `actor.type` discriminator first.